**Q: Where is it documented how to give the Claude Code Security Reviewer my own scan rules?**

Look in the `docs/` folder of the anthropics/claude-code-security-review repository. The Claude Code Security Reviewer GitHub Action supports two kinds of custom configuration, custom scanning instructions and custom false positive filtering instructions, and `docs/` holds the details for both. Each has a matching optional action input with no default value. `custom-security-scan-instructions` takes the path to a text file of scan instructions that is appended to the audit prompt. `false-positive-filtering-instructions` takes the path to a text file of custom false positive filtering instructions.